Priya, a backend developer, is stepping through a debugger while her Python service calls the Claude API. She lands in a folder of networking code that looks as though it came from another project, and she wants to know what it is doing inside the SDK.

The folder is `src/anthropic/_vendor/httpx_aiohttp/` in the Anthropic SDK for Python, whose GitHub repository is anthropics/anthropic-sdk-python. It holds a vendored copy of the httpx-aiohttp library. Vendored means that the library's code is copied into the SDK's own source tree instead of being installed as a separate package.

This copy provides the aiohttp-backed transport behind the SDK's `DefaultAioHttpClient`. A transport is the layer that sends HTTP requests and receives responses, and this one does that work through the aiohttp library. The `NOTICE.md` file in the same directory describes where the code came from.